The message "No dataframes to concatenate." together with a return value of `None` means that not one Parquet file was downloaded in the Claude Cookbook's MongoDB chatbot notebook (March 6, 2024). If at least one file did arrive, the pandas DataFrames collected in `all_dataframes` are joined into a single, freshly reindexed DataFrame:

```python
combined_df = pd.concat(all_dataframes, ignore_index=True)
```

Both outcomes come from the notebook's Python function `download_and_combine_parquet_files`.